The QuickDesign custom connector is added to claude.ai once. The user opens https://claude.ai, clicks their profile at the bottom left, goes to Settings → Connectors and clicks "Add custom connector". They paste the server URL, leave authentication on the default OAuth and click Add.

```
https://app.quickdesign.io/api/mcp
```

After login and consent, `quickdesign_*` tools are available in any new chat, with no CLI installed.